**Poking a stalled session can leave its workflow runs worse off**

Retry logic that nudges any idle agent is risky for a Claude Managed Agents (beta) session whose threads have all stopped at the spend cap. The nudge in question goes through without an error, halts no thread and leaves no entry in the event list, so it looks harmless. Open workflow runs, however, can be paused by it, and changing or removing the budget won't restart those runs. The event with this behavior is `user.interrupt`.